**Q: Zoom Meeting SDK, Windows: what call begins a local recording, and why does it take a `time_t`?**

The call is `StartRecording` on `IMeetingRecordingController`, and it takes a `time_t` by reference so it can fill in the start time. The partner-built Zoom plugin's example (anthropics/knowledge-work-plugins) wraps it in a function that first runs `canStartRecording()`, its support and permission check:

```cpp
void attemptToStartRecording() {
    if (!g_recordController) return;

    if (!canStartRecording()) {
        return;  // Permission request will trigger callback when granted
    }

    time_t startTime;
    SDKError err = g_recordController->StartRecording(startTime);

    if (err == SDKERR_SUCCESS) {
        std::cout << "Recording started at: " << startTime << std::endl;
    } else {
        std::cerr << "Failed to start recording: " << err << std::endl;
    }
}
```

A failed check makes the function return early. If that check sent a permission request to the host, the privilege callback calls `attemptToStartRecording()` again once privilege is granted.